Two days after launching an ad for a new candle range, a marketing assistant sees little return and wants to move the money elsewhere before his manager notices. When he asks the merchant agent from Anthropic's commerce-agents repository, the back-office agent for a business's staff, its marketing-campaigns skill directs Claude to hold off on a verdict.

The skill tells Claude to report a campaign with a short window or thin spend as too early to read or to reallocate on. The answer is also meant to give the date the campaign becomes worth reading. Claude takes that date from the campaign's dates and the local time it was given. For the candle ad, the assistant should hear that the results are too early to support moving budget, along with a date on which to look again.